Linked account is one of the fields that can appear in the Create key dialog of the Claude Console when making an Anthropic API key. For this field, the Claude Academy course "Building with the Claude API" has learners keep their own account. Some users will not see every field, because that depends on their organization and role.